A recipe-planning assistant on Claude Haiku 5.5 edits an earlier user message when a cook swaps an ingredient. Its developer sees no errors in testing and concludes that the edit is harmless.

That conclusion is unsafe. The edit fails the prefix check, which compares `system`, `tools`, and earlier messages with what preceded each returned thinking block when it was produced. With the beta setting `prefix_mismatch_behavior` unset, Claude Fable 5.1, Claude Opus 5.5, Claude Sonnet 5.5, and Claude Haiku 5.5 have two possible outcomes outside the Message Batches API. The API may reject the request with a 400 error, or it may return no error. In the second case the failing blocks reach the model as ordinary input, the developer pays for them, and Claude Haiku 5.5 works from reasoning about the old ingredient list. The swap belongs in a new message at the end of the conversation.